**`user.interrupt` compared with a stop request in `user.message`**

`user.interrupt`, sent with the primary thread's ID or with no `session_thread_id`, halts the agent's turn in Claude Managed Agents (beta). It ends no workflow run (an execution of an agent-written program that runs many agents). A `user.message` asking the agent to stop its runs is the way to end them, and each stopped run gets the `result` `{"type": "stopped"}`. In Python:

```python
client.beta.sessions.events.send(
    session_id,
    events=[
        {
            "type": "user.message",
            "content": [{"type": "text", "text": "Stop all of your workflow runs."}],
        },
    ],
)
```